**The single-call agentic loop in Python (Claude Messages API)**

A single-call agentic loop handles one `tool_use` block (Claude's request to run a tool) per response. It makes a first request, then repeats four steps: find the block, run the tool, append both turns, and request again with identical arguments. Here `client` is `anthropic.Anthropic()`, `tools` holds your definitions, `messages` is the history, and `run_tool` is your own function.

```python
response = client.messages.create(
    model="claude-opus-5-6",
    max_tokens=1024,
    tools=tools,
    tool_choice={"type": "auto", "disable_parallel_tool_use": True},
    messages=messages,
)

while response.stop_reason == "tool_use":
    tool_use = next(block for block in response.content if block.type == "tool_use")
    result = run_tool(tool_use.name, tool_use.input)

    messages.append({"role": "assistant", "content": response.content})
    messages.append(
        {
            "role": "user",
            "content": [
                {
                    "type": "tool_result",
                    "tool_use_id": tool_use.id,
                    "content": json.dumps(result),
                }
            ],
        }
    )

    response = client.messages.create(
        model="claude-opus-5-6",
        max_tokens=1024,
        tools=tools,
        tool_choice={"type": "auto", "disable_parallel_tool_use": True},
        messages=messages,
    )
```